**Q: We're thinking of moving our Claude Managed Agents work onto Claude Platform on AWS. One blocker on my list is scheduled deployments. When did that gap close, if it has?**

It closed on October 14, 2026, when scheduled deployments for Claude Managed Agents became available on Claude Platform on AWS. You can take that item off the blocker list, and any internal note from before that date saying the feature is missing there is out of date. Check the platform name when you update your plan: the announcement named Claude Platform on AWS, which is listed as a separate channel from Claude in Amazon Bedrock.